# When does saving again help?

A workspace under Enterprise Frontier Safeguards (EFS, in beta) can store its data in an Amazon S3 bucket that you own. When the Claude Console rejects the storage settings, a second save may work at once, work after a fix, or never work.

**Saving again is the remedy itself** for two messages: that Anthropic can't check the bucket's setup, and the bare statement that workspace settings failed to update. First verify that the bucket remains selected under both storage settings, **Sealed Safety Data storage** and **Safety Case and Transcript storage**. An error about Anthropic Human Review also belongs here, but only if your organization has Anthropic's approval to turn it off and its policy doesn't require it. In that case, reload the page before saving. If any of these errors recurs, contact your Anthropic account team.

**Saving again works after a fix** when a bucket whose roles don't have fixed names is refused under **Safety Case and Transcript storage** with failed checks listed. Correct what they list. Missing Human Review approval also needs action first: an Organization Admin accepts the terms, or you ask the account team if none are offered.

**Saving again isn't the answer** for a bucket whose roles have fixed names, such as `anthropic-efs-ingest`, because it can't receive Transcripts and Safety Cases. Check for this when a bucket is selected under that setting and the error lists no checks and doesn't mention Human Review. For a bucket without fixed names, three refusals under that setting go to the account team:

- The only failed check starts with "Another organization's External Storage".
- The message says that the bucket can't store Cases and transcripts.
- The message says that storage can't be attached for transcripts yet.